**Volatile content and the Claude prompt cache**

Volatile content is any part of a Claude API request that differs from one call to the next. Its position matters under prompt caching, because the cache is a prefix match and an edit of any size invalidates everything that follows it in the prefix. A changing value placed near the start therefore invalidates more than the same value placed further along. Two related habits come from the same rule: a frozen system prompt, whose text never varies, and a deterministic tool order, in which tools are listed the same way on each request.